**Q: The rows in my `results.jsonl` have grades but no `usage` or `latency_s`. I only care about quality, so can I accept this `/claude-api hillclimb` round anyway?**

Fix the eval runner first. In `/claude-api hillclimb`, the claude-api skill's loop for improving a Claude-powered app against a fixed eval, the cost and latency columns depend on the `usage` and `latency_s` fields of each result row. Rows that lack those fields mean the runner has a bug. The same diagnosis applies when a round's row displays `$0.00` for cost or `0.0s` for latency. None of those figures count as results, so don't read them as a cheap or fast variant. Every metric and performance column is expected to be present and plausible before the round's report is used, including columns you aren't optimizing.